Cutting a budget or effort too far, or moving to a model that is too weak for the job, loses quality, whereas turning on prompt caching or batching requests puts none at risk. A Claude API project therefore takes the savings that carry no quality cost before it considers those that do. In the vocabulary of Anthropic's cost workflow, the free wins go at the start and the tradeoffs are held until the end.